**Release readiness notes: a C# service with per-request handlers and refusal fallback**

A team is about to ship an Anthropic C# SDK service on the Claude API. It uses middleware, which the C# SDK registers as handlers that run before a request is sent and after its response arrives. Four items were verified.

**Support status.** Middleware is Available for the Messages API with all models, on the Claude API and on every other supported platform, Amazon Bedrock and Microsoft Foundry among them. A later Managed Agents feature would use middleware support that is in Beta.

**One-request handlers.** A developer used to Go expected an extra handler to land behind the client's handlers. C# alone behaves differently: a request that needs its own handlers receives a completely new list, and list position controls execution order. The team now writes out every handler that such a request should run.

**Position relative to refusal fallback.** The built-in refusal-fallback middleware, which must be registered, resends declined `client.Beta.Messages` requests to a fallback model. That second request bypasses handlers positioned ahead of the fallback middleware and visits only those behind it. In each per-request list the logging handler was placed after the fallback handler so that the resend is logged too.

**Streaming path.** The streaming endpoint originally assumed that a refusal could surface only after all fallback models were used up. That assumption is wrong, because for a streaming request the middleware can return the refusal without resending while a fallback model is still unused. The endpoint now handles `stop_reason: "refusal"` itself.